Six steps separate a request to tidy a HubSpot deal from the finished changes in Anthropic's worked example of a deal cleanup: working out the intent, collecting context, resolving which deal and contacts are involved, going through the cleanup checklist, stopping at an approval gate, and carrying out whatever was approved. A report of the written changes closes the run. This sequence is the cleanup path of the crm-autopilot skill, which ships in the Small Business plugin.